Thinking that is always on, a property of some Claude models, has two cost consequences on the Claude API. First, effort (`output_config.effort`) becomes the main control over how much is spent on thinking, because turning thinking off is not an option. Second, migration can raise the bill: a workload that previously ran without thinking can be charged for more output tokens after it moves to such a model, even though the move was the only change.